"Threading is Required" is the first key pattern in the Zoom plugin's guide to sending raw data with the Windows Meeting SDK. The guide's reason is that sending frames within SDK callbacks will block the SDK. It says to always use a separate thread, so a callback such as `onStartSend()`, which fires when the SDK is ready for frames, only launches a detached thread that does the sending.

```cpp
void onStartSend() override {
    std::thread([this]() { SendFrames(); }).detach();
}
```